`search_codes` is a tool of the ICD-10 Codes connector, which the icd10-cm-skill in the anthropics/healthcare repository uses to find ICD-10-CM diagnosis codes. The skill has Claude call it with this setting:

```
code_type="diagnosis"
```

The query is built from two parts: the clinical note's own wording, and the specificity decision Claude already made in Step 2 about how detailed the code should be. When that decision was "unspecified," the word "unspecified" is placed in the search terms.